**Worked example: from pilot to a verified two-variant report**

A developer uses the claude-api skill's `/claude-api build-eval` workflow on a support-reply app. The inputs are reviewed, the grading method is validated and the runner script works, which leaves the baseline number. The pilot, a trial run made earlier, touched only part of the input set, so it cannot be reused. Claude runs the full set against the model the developer cares about and stores it as `baseline`.

A rewritten prompt is then tried, and its results go in a directory named `new-prompt`. The full viewer's header reports "1 variant". Since only `baseline` and `v<N>` are accepted names, `new-prompt` was dropped without notice. Renaming it `v1` and rebuilding brings the count to two.

Clicking the `v1` row in the Summary table opens its diff drawer, which turns out to be empty. That drawer depends on the variant's `change.md` and `change.patch`, and neither was written. With both supplied and the report rebuilt, it shows the diff and the rationale.

In the Eval table, the declared metric columns display dashes because the runner wrote `grade` as a bare value. The viewer needs a `{metric_id: number}` dict, so the runner is changed to map each metric id to its score. Had this report come from `build-report-lite.mjs`, the same error would have surfaced as a blank per-variant column, a symptom that also occurs when every rep has a non-ok `status`.

The developer finally gets the path `.claude/hillclimb/<flow>/report.html` and a one-line headline with the baseline score. The raw `results.jsonl` is not what they are pointed to.